**Data handling categories for message threads**

Message threads, the beta feature that a Claude Messages API request activates with the `thread` parameter, are rated in two data handling categories.

| Category | Status |
| --- | --- |
| Zero data retention (ZDR) | Not eligible |
| HIPAA | Not eligible |

Neither category offers eligibility. The HIPAA status has a visible effect in the API: threads are not supported for organizations that have HIPAA readiness enabled. The ZDR status is limited to threads and leaves other ZDR eligible features unaffected.